**Which gem do I install for the Claude API?**

*Ruby script, plain `ruby app.rb`, no framework. What's the gem called and what do I require?*

The Anthropic Ruby SDK ships as the `anthropic` gem. Install it from the shell:

```bash
gem install anthropic
```

Then load it at the top of your script with the same name and create a client:

```ruby
require "anthropic"

client = Anthropic::Client.new
```

The gem name and the require string are both lowercase `anthropic`, while the module you reference in code is `Anthropic`. Once the client exists, requests to the Claude API go through calls such as `client.messages.create`.